**article-to-video (Descript plugin for Claude)**

`article-to-video` is part of the Descript plugin in the Claude marketplace. It turns a blog post, article, or newsletter into a short video. The key points of the written piece appear as on-screen text over stock b-roll (supplementary footage) and music. The listing says the result is made for sound-off feeds like LinkedIn and Instagram.